The Compliance API controls whether an organization can read its Access Transparency events, not whether those events get recorded. These events log human access to covered content by Anthropic personnel. While the Compliance API is off, Anthropic continues recording them, but the organization cannot retrieve them. Once the Compliance API is turned back on, its Activity Feed returns the events, including the ones recorded during the time it was off.